Access Transparency, Anthropic's record of human access to customer content delivered through the Compliance API, is not available on Microsoft Foundry. It also does not cover Amazon Bedrock or Claude Models on Google Cloud (Google managed). Those two are partner-operated platforms, and customers using them should refer to the transparency controls that each platform provides.